**Recovering run state after a dropped stream**

When the event stream of a Claude Managed Agents session (beta) drops, whatever was emitted during the gap isn't replayed on the next connection. There is also no endpoint that returns a list of workflow runs, the executions of agent-written programs. The session's event history fills the gap. List the events page by page, feeding `next_page` from one response into `page` on the next request, and stop when it's absent or `null`. To fetch just the run events, name each wanted event type as an entry in the `types` filter (`types[]` for curl).